The developer of an IT console for a chain of climbing gyms drafts a confirmation dialog: "This logs the employee out of our workspace only." The button behind it calls the Admin API's beta endpoint `POST /v1/organizations/users/{user_id}/sign_out` for Claude Enterprise (claude.ai).

That wording understates what happens. The sign-out reaches the person's whole Claude account. An instructor who also belongs to another organization, or who has an individual plan, loses those sessions as well. Sessions, trusted devices and push-notification registrations belong to the account, not to the gym's organization.

OAuth tokens are the exception: only those issued for the calling organization end. Ending tokens for another organization takes a request there with that organization's key.

A more accurate dialog warns that the employee is signed out of Claude on every browser and device, keeps their seat and role, and can sign in again right away.